**Runbook: retiring a departed user's vault**

*Applies to:* a Java service that keeps one Claude Managed Agents vault per user. A vault stores the credentials that sessions use to reach MCP servers, and its methods are in the SDK's beta namespace.

*Trigger:* a user closes their account, and the service should retire their vault.

**1. Get the vault ID.** Take it from the record that your service saved when it read `vault.id()` at creation. Check the prefix, since vault IDs open with `vlt_` (for example `vlt_01ABC...`). It is the same value that the service earlier gave to `credentials().create` and to `.addVaultId(...)` on each of the user's sessions.

**2. Know how the vault was labeled.** Vaults in this service are tagged at creation with the owner's ID from our user table. The metadata builder accepts key and value pairs, and each value is wrapped with `com.anthropic.core.JsonValue`:

```java
VaultCreateParams.Metadata.builder()
    .putAdditionalProperty("external_user_id", JsonValue.from("usr_abc123"))
    .build()
```

The `external_user_id` entry is what links the vault to user `usr_abc123`.

**3. Use the right level of the client.** Vault operations, `create` and `archive`, hang off `client.beta().vaults()`. The nested `client.beta().vaults().credentials()` is for adding a credential with `create` or changing one with `update`, and this procedure does not need it.

**4. Archive.** Pass the ID and nothing else:

```java
client.beta().vaults().archive(vault.id());
```

**5. Clean up the caller.** Remove the stored `vlt_` value from the user's active record, so that the session-creation code stops passing it to `.addVaultId(...)`.